**Q: I just upgraded anthropic-sdk-go and noticed something called Bedrock under the beta client. What's in there, and how are the types named?**

`client.Beta.Bedrock` is a beta namespace in the Anthropic Go SDK that groups three resources: `Agents`, `Sessions` and `MemoryStores`. You reach them as `client.Beta.Bedrock.Agents`, `client.Beta.Bedrock.Sessions` and `client.Beta.Bedrock.MemoryStores`.

Two prefixes cover most of the type names. The params structs you pass in start with `anthropic.BetaBedrock`, for example `anthropic.BetaBedrockAgentNewParams`. Most response types start with `anthropic.BetaManagedAgentsBedrock`, for example `anthropic.BetaManagedAgentsBedrockAgent`.

Some responses break the second pattern. Deleting a session returns `anthropic.BetaManagedAgentsDeletedSession`, which has no "Bedrock" in its name, and sending session events returns `anthropic.BetaManagedAgentsSendBedrockSessionEvents`, where `Send` comes before `Bedrock`.